**I assumed drawing and highlighting in a Zoom cobrowse session get set up when the SDK is initialized. Is that how the Zoom plugin for Claude describes it?**

Yes. The partner-built Zoom plugin, kept in the GitHub repository anthropics/knowledge-work-plugins, is a Claude plugin for planning, building and debugging Zoom integrations. Its `cobrowse-sdk` skill includes an example page titled Annotation Tools, at `partner-built/zoom-plugin/skills/cobrowse-sdk/examples/annotations.md`, with this instruction: "Enable annotation settings during SDK initialization to allow drawing and highlighting." According to that example, annotation means drawing and highlighting, and the time to turn its settings on is while the Cobrowse SDK is being initialized. For further detail, the example points readers to the official Features and API references.